API keys in a Claude Agent SDK project should never be hardcoded, and `.env` files should never be committed. TypeScript code should be type checked on a regular basis:

```bash
npx tsc --noEmit
```

Developers are also advised to write test cases for what the agent does, stay on the latest SDK version, follow the SDK documentation, and run a verifier agent ahead of any production deployment. These six recommendations are the best practices published with Anthropic's Agent SDK Development Plugin.